Every few weeks, someone at a regional hospital network flips a Claude setting by hand, and the configuration that the IT developer set in code drifts. Even the organization's owner does it. The developer's current fix is a wiki note asking people to leave things alone.

Claude Tag read-only mode replaces the note with enforcement. While it is on, claude.ai and Slack refuse a defined set of manual changes to Claude Tag configuration, and being an organization owner gives no exemption: a refused change is refused for the owner as well. The mode refuses certain changes rather than all of them, so some edits stay possible.

Before building on it, the developer confirms eligibility. The Claude Tag API is in beta, uses the beta header `experimental-claude-tag-2026-10-21`, and is available to Claude Enterprise organizations only.